At a game studio, a tools programmer downloads a spreadsheet of claude.ai project spend and tries to match rows to game titles by name. Several rows carry an identical label, and his lookup merges them into one.

The behavior is expected. The file produced by **Export CSV** on the spend by project or tag page, under **Organization settings** in claude.ai, shows **Private project** in place of the name of any project that isn't open to the whole organization. Names in that file therefore can't tell such projects apart.

The fix is to key the script on the **Project ID** column, which appears when the export is grouped by project. That ID is also the value that the project tag endpoints (beta) need, so the rows with hidden names still give him identifiers to work with.